Ingrid is refining the wording of her booking agent's system prompt, editing it every few minutes while the agent's tool definitions stay fixed. She worries that each edit throws away everything the Claude API had stored.

With prompt caching, the loss is smaller than that. If she has cache breakpoints (`cache_control` markers) on both the last tool and the system prompt, a request with a new system prompt and the same tools shows two things: a partial cache read for the tools and a cache write for the revised prompt. She pays for processing only the part that changed.

There is an exception. The partial read occurs only when the tools by themselves reach the minimum cacheable length. If her tool definitions fall short of that, their breakpoint never wrote anything, so there is nothing to read after the system prompt changes.